Sketching the architecture of a garden-design planner for nurseries, a developer draws an arrow from her server to Claude and asks what should travel along it so that the right nursery pays.

Linked billing, a Claude Platform beta, gives her two choices. Both rest on the app's operator service account, the non-human account that alone can bill linked customers.

* **The operator's own credential:** The back end authenticates as the account and names the nursery's user profile.
* **The customer's own OAuth access token:** Each connection provides one. It counts as the operator service account, can bill only the nursery it belongs to, and expires within 1 hour.

The second path suits code that she doesn't fully control. Getting new tokens without asking the nursery again requires refresh tokens, which she enables with **Offline access** on the app's **Permissions** tab.